**Two MCP servers, same tool name**

*Slightly annoying situation: my ticketing server and my wiki server both expose a tool called `search`. I'm wrapping both as custom tools on one self-hosted worker for Claude Managed Agents. Will the SDK sort out the duplicate?*

The SDK's MCP helpers keep each server's names as they are, and Claude Managed Agents (beta) requires a custom tool's `name` to be unique within the agent. You have to resolve the collision yourself.

Write the wrapper by hand and give it a prefixed name, for example `wiki_search`. Inside the wrapper, call the server using the original name, `search`. Declare the tool on the agent under the prefixed name, matching what the worker registers. Pick a prefix other than `mcp__` or `ant__`, since both are reserved.